**What updates `healthy` and `last_checked_at` on an EFS storage bucket?**

*I'm building a dashboard for our S3 destinations and want to know which events write these two Admin API fields.*

For an Amazon S3 bucket used as customer-owned storage with Enterprise Frontier Safeguards (beta), `healthy` records whether the latest check passed and `last_checked_at` records when it ran. Three events set them:

1. The bucket is activated.
2. The bucket passes the check that Anthropic runs before it's attached as `safeguards_storage`.
3. On Claude Platform, the daily check reaches a result.

The condition in the third item matters for your dashboard. On a day when the check ends without a result, both fields keep their earlier values.